**I hate following instructions without knowing the reason. Can Claude explain why each exercise is in the routine it made me?**

It can. After creating a routine, Claude can research the biomechanics behind your injury, explain which structures are involved, and show how each exercise targets a specific part of the problem. With patellar tendinitis, for instance, you could ask what structures are damaged, why they get inflamed and what mechanical problem causes the pain, then ask how every exercise in your routine addresses a piece of that. The explanation comes from Claude's research and does not replace medical advice from your doctor or physical therapist.